Lucia registered a tool named `ticket` in her Claude Code mod, which belongs to a plugin called `my-mod`. She filtered the handler on `{ tool: 'ticket' }`, the name she typed, and her lookup code isn't running.

Claude sees a mod's tool under a longer name built from four parts: `mcp__`, the plugin's name, two underscores, and the name passed to `$.tool.register`. Her tool's full name is therefore `mcp__my-mod__ticket`. The `tool.call` hook, which handles Claude's calls to the tool, is filtered to that full name:

```javascript
on('tool.call', { tool: 'mcp__my-mod__ticket' }, async ($, e) => {
  const response = await $.http.fetch('https://tickets.example.com/api/' + encodeURIComponent(e.id))
  return { result: response.ok ? response.text : 'Lookup failed with status ' + response.status }
})
```

The registration in `session.start` keeps the short form, `name: 'ticket'`. By the same pattern, a tool registered as `invoice` in a plugin named `billing` would be `mcp__billing__invoice`.